# Troubleshooting: `-32602` from an MCP Tasks Receiver

**Applies to:** the experimental tasks design in SEP-1686, the Model Context Protocol proposal created 2025-10-20 for the `2025-11-25` specification. The proposal is a historical record, so later protocol changes are not reflected in it.

**Symptom:** the requestor (the side that asked for task execution) gets JSON-RPC error `-32602` (Invalid params) from the receiver (the side that runs the task). Several causes share this code, so read the message text.

**"Failed to retrieve task: Task not found"**
The `taskId` is invalid or does not exist. Receivers MUST use `-32602` for this case in `tasks/get`, `tasks/list` and `tasks/result`. A correct ID can produce the same reply: receivers have no obligation to keep task metadata indefinitely, and a not-found error is compliant once an expired task has been purged.

**"Failed to retrieve task: Task has expired"**
The task expired, and the receiver says so directly.

**"Cannot retrieve result: Task status is 'working', not 'completed'"**
`tasks/result` was called too early. Fetching a result in any status other than `completed` MUST be answered with `-32602`. Check the status with `tasks/get` first.

**"Task ID already exists: 786512e2-9e0d-44bd-8f29-789f320fe840"**
The request reused a `taskId` that already belonged to a different task. Task IDs are client-generated, so send a new unique one. This error appears only on receivers that validate task ID uniqueness.

**An error on a later page of `tasks/list`**
An invalid or nonexistent cursor also MUST yield `-32602`. Cursors are opaque tokens and must be passed back without parsing or modification.

The quoted messages are examples from the proposal, and a given receiver may word its messages differently.